**Practice problems: on-demand compaction, with solutions**

All problems concern on-demand compaction in the Claude API, a beta feature (header `compact-2026-09-04`) that returns a signed summary, called a `compaction` block, for the conversation you send.

**Problem 1.** You compact a history of four messages: user 1, assistant 1, user 2, assistant 2. The user then writes a new message, user 3. What does the next request's `messages` contain?

*Solution.* It contains the `compaction` block first and user 3 after it. The four summarized messages are removed.

**Problem 2.** A colleague sends twelve messages in a compaction request and assumes that the newest few are left out of the summary. Is the assumption correct?

*Solution.* It is wrong. Every message in the request is summarized, once. In later requests Claude receives the summary at the spot where all twelve messages were.

**Problem 3.** The request defines a tool named `send_invoice`. How many times can it run during summarization?

*Solution.* Zero times. The call reads the definition of `send_invoice` and of any other tool, and it executes none of them.

**Problem 4.** You stream the compaction response and log `ping`, `content_block_start`, `ping`, `content_block_stop`. Was the summary lost?

*Solution.* The summary arrived. The single `content_block_start` event carries the whole block, no `content_block_delta` events are sent, and `ping` events may appear before or between the start and stop events.